Wrist pain keeps a financial analyst off the mouse, and he wants a quick way to hop from the slide he's editing to the panels around it. In Claude Slides, the presentation template for Claude artifacts that is available on all plans, F6 does that job.

The editor has five areas: the toolbar at the top, the slide being edited, a formatting toolbar that floats over the selection, the list of slide thumbnails, and the properties panel. F6 moves to the next area and Shift+F6 to the previous one. Cmd+F6 on a Mac, or Ctrl+F6 on Windows, works in place of F6, with or without Shift. Each area remembers where he last was, so he returns to the same spot. If F6 does nothing, it's probably paused, which happens while a menu, pop-up, or dialog is open and while presenting.